`cache_read_input_tokens`, found under `usage` on a response message, reports how many tokens a Claude API request read from the prompt cache. In the Rust SDK (the `anthropic` crate, which is in beta), the full path is `message.usage.cache_read_input_tokens`, where `message` is the value returned by `client.messages().create(...)`. It can be printed with Rust's debug formatter.

```rust
let message = client.messages().create(&params).await?;
println!("Read from cache: {:?}", message.usage.cache_read_input_tokens);
```